A model gateway sells API access to Claude: developers buy it from the gateway and write their own apps. The gateway's engineer copied an onboarding call meant for customers who use a finished product.

On Claude Models on Google Cloud (Google managed), a platform offering Enterprise Frontier Safeguards (EFS, in beta) creates the user profile, the record for one end customer, with `access_type` set to `passthrough` when that customer buys API access from it. Java and PHP spell the field `accessType`; C# and Go use `AccessType`. In the Python SDK:

```python
client = anthropic.Anthropic()

profile = client.beta.user_profiles.create(
    name="Example Co",
    access_type="passthrough",
    policy_attestations={
        "efs_edc_20261119": {
            "type": "list",
            "eligibility_list_id": "elst_011CZkZEw1jJdr7oATSiWoB2",
        },
    },
    workspace_id="wrkspc_01JwQvzr7rXLA5AGx3HKfFUJ",
    betas=["platform-efs-attestation-2026-11-05"],
)
```

The call also marks the profile as eligible, using the ID of Anthropic's eligibility list and the gateway's default workspace ID.